**Q: I'm writing a small wrapper around Claude Managed Agents on Amazon Bedrock. I have a session ID. Which calls let me read, change, remove or archive that one session?**

Three of the four operations use the path `/anthropic/v1/sessions/{session_id}` in the beta Claude Managed Agents API for Amazon Bedrock, and archiving adds a suffix:

```
GET    /anthropic/v1/sessions/{session_id}            (Get Session)
POST   /anthropic/v1/sessions/{session_id}            (Update Session)
DELETE /anthropic/v1/sessions/{session_id}            (Delete Session)
POST   /anthropic/v1/sessions/{session_id}/archive    (Archive Session)
```

Updating and archiving both use POST, so the path is what separates them: a POST to the bare session path updates the session, while a POST to the path ending in `/archive` archives it. Deleting is its own operation with the DELETE method.